**I'd like a deploy check that fails if an agent's tools don't have the approval setting we expect. Is that visible anywhere in Claude Managed Agents on Amazon Bedrock?**

It is visible in the response you get when you create or update the agent. In this beta, each toolset shows its permission policy, the rule for whether calls need approval, in `default_config.permission_policy`. Java and PHP spell it `defaultConfig.permissionPolicy`, and C# and Go spell it `DefaultConfig.PermissionPolicy`. Your check can compare that value with what you intended, which also reveals the default that a toolset received when you set none.

Include agents that someone created in the Amazon Bedrock console. The console sets its own values, so read those agents back as well.